`toolRunner()` sits under the `beta` namespace of the Anthropic PHP SDK client and is the SDK's beta tool runner, the alternative to a manual tool loop for Claude tool use. The call is:

```php
$client->beta->messages->toolRunner()
```

It depends on the client having a `->beta` property. Through at least SDK version 1.22.0, `MantleClient` for Amazon Bedrock and `Foundry\Client` for Microsoft Foundry have none, so code on those two clients uses the manual tool loop.